**Most agents in the Chronograph GP plugin for Claude seem to do one job each. Is there one that spans the whole workflow?**

There is: `chronograph-gp-analyst`. The plugin's marketplace listing describes it as an "End-to-end GP portfolio and fund analysis orchestrator," where GP means general partner. The outputs it builds include portfolio-company one-pagers, LP (limited partner) quarterly updates, fund quarterly review packs, markup/markdown briefs on valuation changes, and TVPI (total value to paid-in capital) attribution. The plugin's other five agents are each named for one of its output types, for example `chronograph-markup-markdown-brief`, while `chronograph-gp-analyst` covers several of them.